Writing the descriptor file for her first bundled local server, a data engineer needs to know which version to declare and which fields go at the top level.

The descriptor is `manifest.json`, part of every MCPB bundle (a local MCP server packaged with its runtime). The example in the `build-mcpb` skill of Anthropic's mcp-server-dev plugin opens this way:

```json
"$schema": "https://raw.githubusercontent.com/anthropics/mcpb/main/schemas/mcpb-manifest-v0.4.schema.json",
"manifest_version": "0.4",
"name": "local-files",
"version": "0.1.0",
"description": "Read, search, and watch files on the local filesystem.",
"author": { "name": "Your Name" },
```

After `name`, `version`, `description` and `author`, the example has three more top-level blocks. The `server` block contains `type`, `entry_point` and `mcp_config`. The `user_config` block defines install-time settings, and `compatibility` lists the Claude Desktop version range and platforms. Note that `manifest_version` is the string `"0.4"`, matching the `v0.4` schema URL.